SDK version decides whether the beta namespace still attaches `files-api-2025-04-14` to Claude Files API calls. Older releases send it from `client.beta.files` (C# and Go `client.Beta.Files`, Java and Rust `client.beta().files()`, PHP `$client->beta->files`) even with no beta names passed. That stops at Python 1.2.0, TypeScript 0.122.0, C# 12.44.0, Go 1.68.0, Java 2.59.0, PHP 0.45.0, Ruby 1.67.0 and Rust 0.1.0, so only those releases and later ones let you migrate while keeping the beta namespace. The migration step is otherwise to call the stable namespace: `client.files`, written `client.Files` in C# and Go, `client.files()` in Java and Rust, and `$client->files` in PHP.